A team in Claude Managed Agents (beta) built around a cheaper reviewer can be bypassed if the coordinator defines agents of its own, since those run on the coordinator's model with all its tools. The same goes for a roster meant to keep tool sets narrow. Restrict direct delegation under `subagents`, and, if dynamic workflows are on, restrict workflow runs too by listing the workers in `workflows.predefined_agents`. In both places the setting is `inline_agents: {"type": "disabled"}`. These Python members of a `multiagent_20261001` block use an existing `reviewer`:

```python
"subagents": {"type": "enabled", "predefined_agents": [reviewer.id],
              "inline_agents": {"type": "disabled"}},
"workflows": {"type": "enabled", "predefined_agents": [reviewer.id],
              "inline_agents": {"type": "disabled"}},
```